The Enterprise Admin Console is one place to list remote MCP servers for the Claude Office add-ins (Excel, PowerPoint, Word, Outlook) on a third-party platform. A server that comes from the console has no `discover` field, the setting that controls OAuth sign-in for entries in `mcp_servers`. A console server with no headers always offers a sign-in. One with headers and no OAuth setting connects as soon as the add-in loads.